**`claude import` says it's "not yet available in this build". Does that mean I installed the wrong version?**

Despite the wording, the message reports the state of a feature flag. Claude Code turns `claude import` on through a flag that it fetches from Anthropic and caches on disk. When the cached value is off, the command exits with code 1 without starting the import and prints:

```text
`claude import` is not yet available in this build. Run `claude` and use /mcp or edit ~/.claude/settings.json directly.
```

The usual causes are a fresh installation that hasn't fetched the flag yet, use through a cloud provider or a Claude apps gateway where feature flags aren't fetched, or an environment variable such as `DISABLE_TELEMETRY` that turns fetching off.